While comparing two downloads from Anthropic, an engineer at a translation service notices that a long-standing client appears in the older file and is missing from the newer one. The client's requests to Claude already run without data retention, and she is about to switch that off.

She doesn't have to. The files are versions of Anthropic's eligibility list for zero data retention (ZDR), and companies can be removed between versions. On Claude Platform, an end customer who was eligible when you first served them with ZDR keeps that eligibility after coming off the list, unless Anthropic tells you otherwise. The eligibility mark on the client's user profile is also unaffected by the new version.

Claude Opus 5.6 has its own timing rule: the end customer must be eligible when you first serve them with ZDR on or after February 1, 2027.